**Getting the seat right at the moment of provisioning**

Every Monday, Tomás, an IT specialist at a game studio, works through a list of newly added staff and moves the artists and writers by hand from one Claude seat to another. He wants programmers and non-programmers to start on the correct seat without this weekly cleanup.

The studio has a legacy Claude Enterprise plan with Chat seats (Claude on web, desktop, and mobile apps) and Chat + Claude Code seats (the same, plus Claude Code). The chore exists because JIT or SCIM provisioning gives each new user the highest-available seat type, Chat + Claude Code if one is available.

Advanced Group Mappings fit his need. Used with JIT or SCIM, they provision users directly to a specific seat type, so artists can start on Chat and programmers on Chat + Claude Code.